The sample prompt for plain-text math turns off the LaTeX notation that Claude's latest models use by default for math and technical explanations. It has three parts: a request for plain text only, a ban on LaTeX, MathJax and similar markup, and a list of the ordinary characters to use in their place. Add it to your prompt as written:

```text
Format your response in plain text only. Do not use LaTeX, MathJax, or any markup
notation such as \( \), $, or \frac{}{}. Write all math expressions using standard text
characters (e.g., "/" for division, "*" for multiplication, and "^" for exponents).
```